**What comes back when an RBAC Role is retrieved successfully**

A Claude Enterprise organization that requests a role-based access control (RBAC) Role by ID from the Claude API, using `GET /v1/organizations/rbac_roles/{rbac_role_id}`, receives HTTP status 200 and a JSON body when the call succeeds. In the example body, the role's identifier is in `id` and its name in `display_name`, two timestamps are in `created_at` and `updated_at`, and `source` and `type` complete the set. That body is an `RBACRole` object, the return type of Get RBAC Role. Other organization types cannot use the endpoint.